The selector at the top of the Claude Console's Data retention page (platform.claude.com/data-controls/retention) switches between the organization and an individual workspace. Choosing a workspace lets you select the **Enterprise Frontier Safeguards** card for it. Choosing **Organization** shows organization-level settings for this Claude Platform beta, including the one that governs future workspaces: **Policy for new workspaces**. If you're looking at a single workspace and want the policy, switch the selector to **Organization**.